**Reusing an uploaded file without sending it again**

A developer who wants to ask Claude about the same PDF across many requests doesn't need to resend its content. After one upload to the Claude Files API, the response carries an `id` such as `file_011CNha8iCJcU1wXNR6q4V8w`. Each later Messages API request names the file by placing that value in a content block of the user message, under the key `file_id`. Any model that supports the file type accepts the reference. In the Python SDK:

```python
import anthropic

client = anthropic.Anthropic()
file_id = "file_011CNha8iCJcU1wXNR6q4V8w"  # id from the upload response

response = client.messages.create(
    model="claude-opus-5-6",
    max_tokens=1024,
    messages=[{"role": "user", "content": [
        {"type": "text", "text": "Please summarize this document for me."},
        {"type": "document", "source": {"type": "file", "file_id": file_id}},
    ]}],
)
print(response)
```